Among the saved searches in a coding-assistant startup's observability platform is one called "compaction tokens". An engineer wrote it while Claude's trace export was still in preview, and she is now reviewing every such query to bring it up to date.

The feature is OpenTelemetry export from the Claude API, which sends spans (trace records of work that the API ran) to a destination, the OTLP endpoint that an admin registers. Her search reads the model name and token usage from `anthropic.compaction` spans.

To migrate from the beta, a query that needs a compaction's model or token usage should use the `anthropic.model_request` spans under the `anthropic.compaction` span. She rewrites the search to find each `anthropic.compaction` span, go down to the `anthropic.model_request` spans beneath it, and take the model and token counts from those.